# Decision Guide: Copying or Moving Your Claude Data

Exporting data and moving work into an organization are separate operations in Claude. Find your goal below.

**"I want a copy of my personal account's chats."** Run a data export. On the Claude web app or Claude Desktop, go to Settings > Privacy and click "Export data". Use one of those two, since Claude for iOS and Claude for Android have no way to run an export.

**"I want my history in a different personal Claude account."** This isn't possible. An export can't be imported into another personal account, and Anthropic doesn't support migrating data between personal accounts. The export serves as your own copy.

**"I'm joining a Team or Enterprise organization and want to bring my work."** You don't need an export for this. Much of your personal Claude work can be brought directly into the organization's workspace. Two limits apply: not everything moves, and the option exists only when your personal account and your organization use the same email address.

**"I'm the Primary Owner of a Team or Enterprise organization."** Your personal settings don't show the "Export data" button. Your route is Organization settings > Data and privacy, where you export the whole organization's data.

| Goal | Route |
|---|---|
| Copy of a personal account's data | Settings > Privacy > "Export data" (web app or Claude Desktop) |
| Personal account to personal account | Not supported |
| Personal account to Team or Enterprise | Direct move, same email address required |
| Whole organization's data | Primary Owner, Organization settings > Data and privacy |